How large should the output limit be for a Claude Sonnet 5 job that calls tools many times, and what will the job cost? Both answers need to allow for thinking that can follow each tool result. The same thinking is what a developer sees when reasoning appears in the middle of the tool loop. Claude Platform's term for it is interleaved thinking, meaning thinking between tool calls.